The retrieval rule in `/math-proof:siege`, a skill of Anthropic's math-proof plugin, concerns the running summary that the judge rewrites each round. It holds that the summary is a compression and "can drop or invert what a result actually said". Before relying on or contradicting a prior result, the judge first reads that result's answer file and works from what it actually says. The rule covers the summary rewrite, a ledger line, the choice of target and a decision to conclude.